**Q: I've been buying stock for fifteen years and I don't approve numbers I can't check. Am I right that Anthropic's inventory-planner skill shows its working on each recommendation?**

Yes. The inventory-planner skill in Anthropic's small-business plugin has every line of the buy list carry five numbers: velocity (units sold per day), days of cover (how long the stock on hand lasts), lead time, quantity and cost. The skill gives a practical reason for the rule: an owner who can see the reasoning approves in a minute, while one who cannot see it rebuilds the whole thing by hand.